**What signal should a production Claude Managed Agents client wait for between approving a custom tool call and actually executing it?**

Wait for the server to echo your `allow` on the event stream. An interrupt can close a call during approval, and the `user.tool_confirmation` for a closed call still returns 200, but it is never echoed. The echo is therefore what separates a live call from a closed one.

Don't block your whole loop on it, though. The echo can wait for calls that came earlier in the same turn. If a turn has calls A and B and you have approved B, answer A right away instead of holding it until B's echo shows up.